**Q: I'm new to this, and I've heard that even public benchmarks contain wrong answers. Is that true, and how would I check mine?**

According to the eval-audit-and-sweep skill in Anthropic's "Picking the Right Model" workshop materials, it is true: public benchmarks routinely ship with a non-trivial fraction of wrong or arguable labels. Its audit guide adds that community re-annotations of widely used reasoning and coding benchmarks have repeatedly found meaningful label error rates in the originals. The skill's check on ground-truth labels, the expected answers that outputs are scored against, is to sample ten or so tasks and independently re-derive those answers. Wrong labels matter because they put a ceiling on measurable accuracy that has nothing to do with the model.